**Q: Our team handles trademarks only, no patents. I assume the invention-intake command in the claude-for-legal ip-legal plugin isn't meant for us?**

That's correct. `/ip-legal:invention-intake` is a first-pass screen of invention disclosures, used to triage whether an invention warrants a prior-art search and patent counsel review. Before reading a disclosure, the skill has Claude read the practice profile, the plugin's `CLAUDE.md` file that describes your practice. If that profile shows a trademark-only or copyright-only practice, with no patent practice, the skill instructs Claude to say that this is the wrong tool and to route the user elsewhere.